**Q: We run a remote HTTP MCP server. Since we return a task, can we do our slow setup first and then reply to Claude Code with the handle?**

Reverse the order. On an HTTP MCP server or a claude.ai connector server, your task answer to Claude Code's `tools/call` has to start within the per-request timer. Returning a task lets the job run long, but it doesn't extend the time you have to begin that first response.

Accept the job, create the `taskId`, and immediately reply with the task object (`"resultType": "task"`, `"status": "working"`). Run the setup and the real work after that, and report progress and the outcome in your responses to the `tasks/get` requests that Claude Code sends.